Months ago, Thandi configured an MCP server by hand so Claude Code could use her issue tracker's tools. This week she installed a plugin that ships the very same server. She expected to see every tool twice and was about to delete her own configuration to avoid that.

Claude Code 2.1.71, released on March 7, 2026, improved deduplication for this case. A plugin-provided MCP server that duplicates a manually configured one, meaning it has the same command or URL, is skipped. That prevents duplicate connections and duplicate tool sets. It is the plugin's copy that is skipped, so Thandi can leave her own configuration in place. To see which servers were suppressed, she opens the plugin menu:

```
/plugin
```